Admin API keys serve the organization side of Claude Platform. The Admin API and the Compliance API are two examples of what they work with: APIs that manage an organization and report on it. The limit to remember is that an Admin API key can't call Claude, so it doesn't work for sending a message to a model. Calling Claude with a key requires the other kind, the Developer API key.